When Claude reads Notion from a channel in Claude Tag, whose credential does it use? It uses its own, and no individual's credential is involved. This is how the Notion connector for Claude Tag is designed: Claude holds an internal integration secret from Notion, and the content shared with that integration is the content Claude can reach.